**I've just built my first Claude Code plugin with `/plugin-dev:create-plugin`. How do I try it out on my own machine?**

Phase 7 (Testing & Verification) of that workflow, part of Anthropic's plugin-dev plugin, tells Claude to show you how. The first option is a command that takes the plugin's directory as an argument:

```bash
cc --plugin-dir /path/to/plugin-name
```

Replace the path with the location of your own plugin. The workflow also gives a second option: copy the plugin to `.claude-plugin/` for project testing. These installation instructions are the first action of Phase 7, and they come before the verification checklist that you then work through.